**At what point should I stop retrying Compliance API local session 503s and tell Anthropic? And what do they need from me?**

Escalate once a condition recurs across runs. That applies to each 503 from the endpoints for local sessions (sessions run on users' machines): index unavailable, captured content unavailable, retention overrides and unreadable tags. Contact your Anthropic representative and give them the value of the `request-id` response header.

Customer-managed encryption keys add a step. If your organization uses one and "Captured content is temporarily unavailable" keeps appearing on the messages endpoint, check the key first. Escalate only if the error continues while the key is usable.

To see whether a service-wide incident is under way, look at status.anthropic.com.